`max_list_cost` is the part of a Claude Managed Agents session `budget` that states the hard dollar cap on spend. The whole object has the shape `{type: "limit", max_list_cost: {amount, currency}}`, and `amount` is in cents, so `"500"` means $5. The budget is optional, but it can only be introduced at creation: an existing one can be changed or removed, while a session created without one can never gain one. TypeScript example:

```ts
await client.beta.sessions.create({
  agent: agent.id,
  environment_id: environmentId,
  budget: { type: "limit", max_list_cost: { amount: "500", currency } },
});
```